**Q: New coder here. With the ICD-10 connector in Claude, I can just type the name the surgeon uses, like "laparoscopic appendectomy," to find the procedure code, can't I?**

For procedures, search differently. ICD-10-PCS, the code set for inpatient procedures, uses standardized terminology instead of common procedure names, so the connector's `search_codes` tool should be given anatomical terms and root operations. "Appendix" is an anatomical term and "resection" is a root operation, while "percutaneous endoscopic" is the wording that corresponds to laparoscopic procedures. A prompt for your case would be: "What ICD-10-PCS codes exist for laparoscopic appendectomy? Search procedures for 'appendix' and 'percutaneous endoscopic'." Diagnosis searches work with disease names or medical terms such as "breast cancer".